# How to transcribe a file with Zoom AI Services Scribe

The `scribe` skill in the partner-built Zoom plugin for Claude describes a five-step workflow for Zoom AI Services Scribe.

**Step 1: Authenticate.** Obtain Build-platform credentials and use them to generate an HS256 JWT (JSON Web Token).

**Step 2: Pick a processing mode.** Scribe offers two. Fast mode fits one short file, while batch mode fits stored archives or large sets of files.

**Step 3: Submit the request.** In fast mode, this is one synchronous call that transcribes a single file:

```
POST /aiservices/scribe/transcribe
```

Fast mode formally accepts up to 100 MB and 2 hours. Staying inside those limits does not guarantee a smooth result in a hosted browser flow, because the browser side can time out before the upstream response comes back.

In batch mode, the submission creates an asynchronous job:

```
POST /aiservices/scribe/jobs
```

**Step 4: Track batch progress.** This step applies to batch jobs. Either poll for job and file status or receive webhook notifications. Four more endpoints are available once jobs exist:

| Method | Path | Purpose |
|---|---|---|
| `GET` | `/aiservices/scribe/jobs` | Lists jobs |
| `GET` | `/aiservices/scribe/jobs/{jobId}` | Shows one job's summary or state |
| `GET` | `/aiservices/scribe/jobs/{jobId}/files` | Shows results file by file |
| `DELETE` | `/aiservices/scribe/jobs/{jobId}` | Cancels a job that is queued or processing |

**Step 5: Keep the output.** Persist the transcript JSON and post-process it. This last step is the same whichever mode produced the transcript.